**Blocking a whole family or a single version in Claude Code**

To shut out every Opus model in Claude Code, an organization writes the family alias `"opus"`. To shut out only Opus 5.5, it writes the model ID `"claude-opus-5-5"`, and that single entry covers the dated and provider-specific spellings of the ID, so they need no separate listing. Both kinds of entry go in `deniedModels`, which Claude Code v2.1.283 and later reads from managed settings only. Adding `best`, `opusplan` or `default` there accomplishes nothing, because those entries are ignored.